**`/usage-credits` for more Enterprise organizations**

`/usage-credits` is a Claude Code command that lets members of an organization request a higher usage limit from their admin. Version 2.1.248 added it for three kinds of Enterprise customer: Enterprise organizations billed through AWS Marketplace, self-serve Enterprise, and Enterprise trials. The command sends a request, and the admin is the person it is addressed to.